# Four mistaken assumptions when planning adaptive thinking on Microsoft Foundry

Under adaptive thinking, Claude weighs each request and decides whether reasoning would improve the answer. Microsoft Foundry offers the feature through the Messages API on two hosting options, one hosted on Anthropic and one hosted on Azure. Plans for Foundry can go wrong in the following ways.

**"Foundry has Fable, so our Azure-hosted setup has it."** The family is tied to the hosting option. Adaptive thinking with Claude Fable or Claude Mythos, in version 5.2, 5.1, or 5, means calling the Messages API on Microsoft Foundry (hosted on Anthropic). Neither family shows up for Microsoft Foundry (hosted on Azure).

**"Claude Opus 4.8 is on the Azure-hosted list, so the rest of 4.x is too."** Opus 4.8 stands alone. Claude Opus 4.7, Claude Opus 4.6, and Claude Sonnet 4.6 are all left off that list.

**"Any Haiku version will do."** Only Claude Haiku 5.5 is listed for adaptive thinking. It is offered on both Foundry hosting options, and also on Claude Models on Google Cloud (Google managed), in each case through the Messages API.

**"A line in the prompt will keep the reasoning short."** On Claude Haiku 5.5, Claude Sonnet 5.5, and Claude Fable 5.2, a prompt does not reliably reduce thinking. Lower effort, the calibrated level that steers how much Claude thinks. To see what the change did, track `thinking_tokens` in the response's usage over a sample of real traffic:

```json
{
  "usage": {
    "output_tokens": 505,
    "output_tokens_details": {
      "thinking_tokens": 163
    }
  }
}
```